**Q: Zoom whiteboard session history: which endpoints?**

Use the three operations under the Archiving tag of the Zoom Whiteboard API. The Whiteboard reference in the Zoom plugin, a partner-built Claude plugin in Anthropic's knowledge-work-plugins repository, lists them as GET requests:

```
GET /whiteboards/sessions
GET /whiteboards/sessions/{seesionId}
GET /whiteboards/sessions/activity/download/{path}
```

The first lists whiteboard sessions, the second lists a session's activities, and the third downloads a whiteboards activity file. The path parameter in the second endpoint is spelled `seesionId` in the plugin's reference, and it is reproduced here exactly as written there.